**Carrying an MCP tunnel's hostname suffix through the install**

The proxy config needs the tunnel's domain, and in a manual install the server certificate needs it too. For MCP tunnels on Claude Platform (research preview), that domain follows the pattern `abcd1234.tunnel.anthropic.com`. Someone installing manually finds it under **Domain** on the tunnel's detail page in the Claude Console and exports it:

```bash
export TUNNEL_DOMAIN=YOUR_TUNNEL_DOMAIN_HERE
```

Someone who used programmatic setup runs `export TUNNEL_DOMAIN=$(sudo cat data/tunnel-domain)` and confirms the result with `echo "$TUNNEL_DOMAIN"`. Either way, the remaining Docker Compose install commands take the domain from `TUNNEL_DOMAIN`.